A logistics company wants to label each of its Claude projects with the warehouse that pays for it, so that usage reports can be read per site. An engineer writes an admin script for this, and it works from one laptop but gets a `404` on every call from the build server, which assembles its headers from a different template.

The labels are project tags, which are managed through the Claude Admin API. Project tags are a beta feature, and the beta header value is `ce-project-tags-2026-10-09`. The header has to be sent with every project tags request, including reads such as listing tag keys. A missing beta header is one of the causes of a `404` on every request, so the engineer compares the two header sets and adds `ce-project-tags-2026-10-09` as the beta header in the build server's template.